**From findings to a memo: calibration and assembly in the launch-review skill**

The launch-review skill belongs to the product-legal plugin in Anthropic's claude-for-legal GitHub repository. It has Claude review a product launch category by category and then judge how serious each finding is. That judgment happens in Step 4, "Calibrate severity," and it depends on a risk calibration table, a record of what blocks a launch at that particular company. The table is stored in `~/.claude/plugins/config/claude-for-legal/product-legal/CLAUDE.md`.

The table sorts issues into three patterns. A finding that matches "usually FYI" is noted and does not block. One that matches "usually requires work" has the work spelled out, with a timeline estimated from the table. One that matches "usually blocks" is flagged prominently and routed according to the escalation table. Some findings are novel, meaning the table has no pattern for them, and here Claude is told to state the gap outright: "This doesn't match any pattern in the calibration — needs a human call."

Step 5, "Assemble the review," turns the calibrated findings into a memo. Its layout follows "Launch review process → output format" in the same CLAUDE.md file, and a work-product header taken from `## Outputs` goes at the top. That header varies with the user role recorded under `## Who's using this`.

Where the config specifies no house format, a default template applies. Below the header comes a title with the review date, launch date, reviewer, and PRD and ticket links. Six parts follow: Bottom line; Findings by category, with skip-noted categories placed last; Action items, a table giving each item, its owner, its due date and whether it is blocking; Escalations; Notes for next time, for patterns that should update the calibration table; and Citation check.